An MCP tunnel that already exists can be brought under Terraform management without creating a new one. All that identifies it is its tunnel ID, the value beginning with `tnl_`, which goes in place of `<tunnel_id>` in this example command:

```shell
terraform import anthropic_beta_tunnel.example_beta_tunnel '<tunnel_id>'
```

The import target is an `anthropic_beta_tunnel` resource from the Anthropic Terraform provider, labelled `example_beta_tunnel` for illustration.